**Code review: missing events after starting a Managed Agents session**

A pull request uses the Python SDK to start a Claude Managed Agents session on a GitHub repository and ask for a review. The session creation passed review unchanged:

```python
import os

session = client.beta.sessions.create(
    agent={"type": "agent", "id": agent.id, "version": agent.version},
    environment_id=environment.id,
    async_tools={"type": "enabled"},
    title="Code review session",
    resources=[
        {
            "type": "github_repository",
            "url": "https://github.com/owner/repo",
            "mount_path": "/workspace/repo",
            "authorization_token": os.environ["GITHUB_TOKEN"],
            "checkout": {"type": "branch", "name": "main"},
        }
    ],
)
```

*Comment 1, approving.* The agent is referenced by ID and version, `title` gives the session a name, and the repository arrives through `resources`. The entry specifies its `url`, the `mount_path` where it appears, an `authorization_token`, and a branch `checkout`.

The next part drew a change request:

```python
client.beta.sessions.events.send(
    session_id=session.id,
    events=[{"type": "user.message", "content": [{"type": "text", "text": "Review the auth module"}]}],
)
with client.beta.sessions.events.stream(session_id=session.id) as stream:
    for event in stream:
        print(event.type)
```

*Comment 2, blocking.* The `user.message` event is shaped correctly, but the order is backwards. A session's event stream carries only what happens after the stream opens, so anything emitted between the send and the open never arrives on it. Use the stream-first pattern and send from inside the open stream:

```python
with client.beta.sessions.events.stream(session_id=session.id) as stream:
    client.beta.sessions.events.send(
        session_id=session.id,
        events=[{"type": "user.message", "content": [{"type": "text", "text": "Review the auth module"}]}],
    )
    for event in stream:
        print(event.type)
```